**Polling loop with `ctx.report_progress` (MCP Python SDK)**

A polling loop around `ctx.report_progress` keeps Claude Code waiting when a single part of an MCP tool's work takes several minutes. The tool starts the job, checks whether it is done, sleeps 30 seconds, and reports the elapsed seconds as a progress update, a short message saying how far along the tool is. The function must be `async def` and take a `Context` parameter. Give the loop a maximum wait as well, or Claude Code could wait for hours on work that never finishes. Here `start_install` and `install_finished` are the example's own helpers.

```python
import asyncio
from mcp.server.mcpserver import Context

@mcp.tool()
async def install_on_tablets(version: str, ctx: Context) -> str:
    """Install a software version on all 12 tablets."""
    await start_install(version)  # start the installation
    seconds = 0
    while not await install_finished():  # check whether it's done
        await asyncio.sleep(30)  # wait 30 seconds
        seconds += 30
        await ctx.report_progress(seconds)  # send a progress update
    return "All 12 tablets have the new version."
```